**`insert`: adding text with the Claude text editor tool**

`insert` is the command of the text editor tool (`str_replace_based_edit_tool`, Claude Messages API) that places text at a specific location in a file. Its parameters are `command`, which must be `insert`; `path`, the file to modify; `insert_line`, the line number after which the text goes; and `insert_text`, the text to insert. The call below adds a comment after line 18.

```json
{
  "type": "tool_use",
  "id": "toolu_01A09q90qw90lq917835lq9",
  "name": "str_replace_based_edit_tool",
  "input": {
    "command": "insert",
    "path": "primes.py",
    "insert_line": 18,
    "insert_text": "    # Check each candidate\n"
  }
}
```